**Analytics > Claude Design**

Analytics > Claude Design shows usage and activity metrics for Claude Design across a Team or Enterprise organization. It includes daily, weekly and monthly active users, plus an active users chart of daily and weekly trends over 1 week, 1 month, 3 months or 1 year. Data is shown in UTC and refreshes daily. Claude Design must be enabled for the organization. On Enterprise plans with the Analytics API enabled, the Analytics API also provides Claude Design analytics.